# The four connector resource kinds compared

In the Anthropic Terraform provider (public beta), the `anthropic_rbac_role_permissions` data source lists an RBAC role's permissions in `items`. Each item's `resource` is a tagged union: it takes one of five kinds, and the kind determines which identifier fields appear. One kind, `organization`, is identified by `organization_id`, a UUID. The other four concern connectors, and they differ both in their identifiers and in the actions they can carry.

| Kind | Identifier fields | Possible `action` values |
|---|---|---|
| `connector_tool` | `connector_id`, `tool_name` | `use`, `always_allow` |
| `connector_scope` | `connector_id`, `scope` | `grant` |
| `connector` | `connector_id` | `use`, `always_allow`, `grant`, `interactive`, `managed` |
| `all_connectors` | none | `use`, `always_allow`, `grant`, `interactive`, `managed` |

The actions fall into three groups. `use` and `always_allow` are tool-access actions. `grant` is the scope action; on a `connector_scope` row it means that the role may receive the named OAuth scope when tokens are minted for the connector. `interactive` and `managed` are authentication-method actions.

The two kinds with a second identifier each carry a single group: tool-access actions for `connector_tool`, the scope action for `connector_scope`. A `connector` or `all_connectors` grant can carry an action from any of the three groups. What separates those two is that `connector` names one connector through `connector_id`, while `all_connectors` has no fields at all.

On a `connector_tool` row, `tool_name` is the tool's published name, but it may not be shown literally. A name with characters outside `[a-zA-Z0-9_-]`, or one that collides with a reserved form, is server-encoded into a stable `{prefix}_{32-hex}` form. That form is a shortened readable prefix of the name plus a hash, and the published name is not recoverable from it.